The `bin/` directory of a Claude Code plugin can hold executables, a change made in version 2.1.91 (April 2, 2026). Executables that a plugin ships there can be invoked as bare commands, meaning by name alone, from the Bash tool, which is the tool Claude Code uses to run shell commands.